After an acquisition, a farm-equipment troubleshooting assistant must move off the Claude API to either Google Cloud or Microsoft Foundry. It reasons hard about a fault, then eases off for parts lookups in the same chat, and the team fears losing models in the move.

That mid-chat change is per-message effort, a beta Messages API feature set by a `system` message with `output_config.effort`. Three destinations match the Claude API's list exactly: Claude Models on Google Cloud (Anthropic managed), Claude Models on Google Cloud (Google managed) and Microsoft Foundry (hosted on Anthropic). Each supports Claude Fable 5.2, Mythos 5.2, Fable 5.1, Mythos 5.1, Opus 5.6, Opus 5.5, Opus 5, Sonnet 5.6, Sonnet 5.5 and Haiku 5.5. The required beta value is `mid-conversation-output-config-2026-07-01`. Microsoft Foundry (hosted on Azure) is the exception, with a shorter list of five models.